Tenants file repair requests with an agent built on the Claude API. It looks up the unit, queries a contractor calendar and books a slot before confirming. The developer adds up the durations of the model calls and reports that sum as the wait, yet tenants say the confirmation takes much longer.

The sum leaves out the tools. The metric that matches this experience is time to last token (TTLT), one of the two latency metrics that `/claude-api latency-optimize` offers. TTLT is how long it takes until the full task is finished, including every model call and every tool run. The calendar query and the booking step belong inside the number, so the timer should run until the confirmation is complete. Whole-task time is also the wait that usually matters for an agent whose user wants the finished result, as these tenants do.